`truncated` is set to `true` on the placeholder `text` blocks that local session transcripts in Anthropic's Compliance API use for non-text content. In a local session (one on a user's machine), each image, PDF, or other binary or structured block is replaced by such a placeholder, for example `[image content not shown]`. Remote transcripts, for sessions in the cloud, omit non-text blocks. In both families, file names appear in tool-call inputs and outputs, and generated artifact content appears inside tool-call inputs.